If you've set `USE_BUILTIN_RIPGREP` to `0` and want to know whether Claude Code actually moved off its bundled binary, the evidence is a Search line that lists the path to your system ripgrep. A Search line still reading `OK (bundled)` means the change hasn't been confirmed. The command that prints this line is `claude doctor`, which you run in your terminal rather than at the Claude Code prompt.